**`claude mcp add --transport http`**

`claude mcp add` registers a Model Context Protocol (MCP) server with Claude Code, and the `--transport http` option declares that the server is hosted at a URL instead of running as a local process. A name for the server and its URL follow the option:

```bash
claude mcp add --transport http claude-code-docs https://code.claude.com/docs/mcp
```

Enter this command in your terminal and not inside a `claude` session, since the server is being configured before a conversation starts.